After a small library update, the type checker in an invoice-parsing service starts flagging lines that passed the week before. The service calls Claude from Python, its tests still pass, and invoices are processed as usual. The developer wonders whether the release was numbered wrongly.

This outcome is permitted by the versioning policy of the Anthropic Python SDK (the `anthropic` package). The SDK generally follows Semantic Versioning (SemVer), with stated exceptions. One exception covers backward-incompatible changes that only affect static types, meaning the annotations a type checker reads, and that leave runtime behavior unbroken. Those can be released as minor versions.

New type errors after a minor upgrade of `anthropic` may therefore reflect a types-only change. The developer can adjust the annotations in the invoice code to match the new release, and should include the type check whenever trying out a minor upgrade.